# Questions and answers: preventing query mistakes with the data-context-extractor domain template

The data-context-extractor skill in Anthropic's Data Analyst plugin includes a template for reference files that each describe one data domain. Several parts of it address ways a query can go wrong.

**What does a reader see first?**
The Quick Reference section, made of Business Context (2-3 sentences on the domain's coverage and key concepts), Entity Clarification, and Standard Filters, a SQL WHERE clause to apply always when querying that domain.

**What if one business term means several things?**
Entity Clarification lists every meaning with its definition, its table and its ID field, then tells the reader to settle the meaning first:

```markdown
**"[AMBIGUOUS_TERM]" can mean:**
- **[MEANING_1]**: [DEFINITION] ([TABLE]: [ID_FIELD])
- **[MEANING_2]**: [DEFINITION] ([TABLE]: [ID_FIELD])

Always clarify which one before querying.
```

**Where do the standard filters appear in practice?**
The first slot in Sample Queries applies them in a basic query:

```sql
-- [Brief description of what this query does]
SELECT
    [columns]
FROM [table]
WHERE [standard_filters]
GROUP BY [grouping]
ORDER BY [ordering]
```

Each sample is labelled by its purpose. A second slot holds another common query, and a third holds a more complex pattern built on a CTE (common table expression, written `WITH ... AS`).

**How are known pitfalls recorded?**
Common Gotchas is a numbered list in which each pitfall has an explanation, with room to show the mistake next to the fix:

```markdown
1. **[GOTCHA_1]**: [EXPLANATION]
   - Wrong: `[INCORRECT_APPROACH]`
   - Right: `[CORRECT_APPROACH]`
```

The template's tips say to document gotchas prominently, because these save the most time.